On registration day, a youth soccer league's scheduling tool runs a session for every division at once. Some helpers halt, and the developer's script instantly tells the agent "keep going."

That message comes too early. Claude Managed Agents limits how much all of an organization's sessions do each minute. In a workflow run (dynamic workflows, beta), an agent-written program runs many agents in session threads, and a thread that meets this limit stops. The sign is a `session.error` on that thread's own stream whose message names a rate limit. Because the limit spans the organization, other divisions' sessions count toward it too.

The script should wait a minute before it asks the agent to continue. Sessions with async tools behave differently for tool calls: the server instead retries a tool call that meets this limit.